CMEK is short for customer-managed encryption keys, an option for data that Claude stores. The organization creates the key itself, in its own AWS KMS, Google Cloud KMS, or Azure Key Vault. Anthropic then uses that key to encrypt certain data at rest. Not all stored data falls under it: the product in use, such as Claude Platform or Claude Enterprise, decides what the key encrypts and what remains under Anthropic's key.